**Question:** Explain like I'm a backend dev with no AI background: what physically is an Agent Skill, and what has to be turned on for it to work?

**Answer:** It's a folder. As introduced with the Agent Skills beta (`skills-2025-10-02`) on October 16, 2025, a Skill was an organized folder holding instructions, scripts, and resources. Claude loaded that folder dynamically in order to perform a specialized task, which made Skills a way to extend what Claude could do. A Skill for producing release reports, for example, might bundle written steps, a helper script and a template. There was one hard requirement: Skills needed the code execution tool to be enabled, so a setup without that tool couldn't use them.